These request fields fail on the Claude API because they combine `xhigh` effort with thinking turned off:

```json
{
  "model": "claude-opus-5",
  "thinking": {"type": "disabled"},
  "output_config": {"effort": "xhigh"}
}
```

Using `max` fails in the same way, and so does either level on Claude Haiku 5.5 with `"disabled"` or on Claude Sonnet 5.5 with `"between_tools"`. In each case the response is the 400 error `output_config.effort '{level}' is not supported when thinking is disabled on this model. Use effort 'high' or below, or enable thinking.`